Contractors pay a small service to file building permit applications on city websites. Its first prototype had Claude operate a full desktop with the computer use tool, even though every step (open the portal, read the requirements, complete the form, switch to a second tab) happens in a webpage.

On Claude Platform, a task that stays entirely inside webpages is a closer fit for the browser use tool. Besides clicking and typing, Claude gets page-aware member tools, the individual operations within the browser toolset, such as `read_page`, `find`, `form_input` and `get_page_text`. With them it can act on references to page elements in addition to pixel coordinates.

The service swaps its `tools` array to this:

```json
{
  "tools": [{ "type": "browser_toolset_20260801" }]
}
```

Its application drives the browser and returns screenshots or page state to Claude.